AI Fluency, as Claude Academy's "AI Fluency for builders" course defines it, means working with AI effectively, efficiently, ethically and safely. The definition appears among the key takeaways of the first lesson, "Welcome to AI Fluency for builders". Learners, who are product people, designers and makers, are expected to be able to state this definition and explain how it applies to their role by the end of that lesson.